A Google Cloud identity connected in Claude Tag's federated agent access lets Claude reach a resource in any project that grants the identity access. That includes a project outside your organization. To limit this reach, bind a Principal Access Boundary policy, which applies to the permissions that Google lists, and allow only the hosts of the services that Claude needs.